**Plugins load partway through our chats via `tool_addition`. Can they run in the background like our other async tools? We also use `thread`.**

A custom tool defined by a `tool_addition` block can have async calls in the Claude Messages API; mid-conversation tool changes are in beta. The message thread is the obstacle. On a thread, expect a 404 error with the code `thread_not_found` when you send a result of either kind for such a tool: a running result (the call is still in progress) or a late result (delivered afterward).

To recover, replay the conversation from your own copy in a new create request, the request that starts a thread, and include the result.